**Is there a Claude plugin for looking up machine learning papers and checking benchmark results?**

Yes. Papers with Code is a plugin listed in the Claude marketplace at claude.com/marketplace/plugins/papers-with-code, and it works through the public Papers with Code catalog. With it you can search for AI/ML papers and read them, find related work, and follow paper lineage. It also lets you browse the catalog's tasks, methods, conferences and organizations. For the benchmark side of your question, the plugin lets you inspect benchmark leaderboards from that same public catalog. The marketplace page carries an "Add to Claude" link.